Enterprise Frontier Safeguards (EFS) has no per-model or per-request switch on Claude Platform. The beta is enabled in the Claude Console for a workspace, and from that point it applies to all requests in that workspace, whichever model they call. An organization that wants part of its traffic left outside EFS routes that traffic through a different workspace. One workspace is excluded altogether: EFS can't be used in the Default Workspace.